Two partners share customer service at a pet-supplies shop, and Luis often cannot tell what his co-owner already settled with a buyer. He wants a written trace on the customer's record. The refund-request example in the ticket-deflector skill, from Anthropic's Small Business plugin, shows one: after the reply is sent via Gmail, a note is logged on the customer's HubSpot contact. With the example's sample data, it reads:

"Ticket Deflector — 2026-04-23: Customer reported damaged product. Full refund of USD 64.00 issued via PayPal (PP-3847-XXXX). Reply sent via email."

The note opens with "Ticket Deflector" and the date. It then records the reported problem, the refund amount issued via PayPal along with its transaction ID, and the fact that the reply went by email. Opening the contact, Luis would find the complaint and its outcome together.